A 30% rise in deal volume was absorbed with no added legal team costs by lawyers supporting a global sales organization, according to a quote attributed to Cecilia Ziniti in an Anthropic case study. Redlining one nondisclosure agreement could previously take half a day across research, markup, and internal review; running contracts with the team's playbook loaded produced a first-pass redline with cited reasoning in minutes. The tool that handled those contracts was GC AI.